**Will a linked web address or a Word document preview inside my hillclimb report? Also, can I collapse attachments that clutter the view?**

Neither previews. The hillclimb renderer, which turns a schema v2 `state.json` into `report.html`, presents `url` attachments and `file` attachments as a chip that you click to download or open. The `file` kind is the catch-all: docx, pptx and anything else without a dedicated kind falls under it. Collapsing is covered too, since attachments of all kinds, chips included, come with a Hide/Show toggle.

```json
[
  { "kind": "file", "ref": "inputs/brief.docx" },
  { "kind": "url", "ref": "https://example.com/pricing" }
]
```